Building an allowlist for `.claude/settings.json` means knowing which read-only calls come up often. Version 2.1.111 of Claude Code, Anthropic's agentic coding tool, added a skill that works this out by scanning transcripts for common read-only Bash and MCP tool calls. Its output is a proposed allowlist in priority order. The skill is called `/less-permission-prompts`.